An admin at a Claude Enterprise customer opens Claude Console to create an Admin API key and sees only the linked Claude Console organizations. The organization at the top is missing. Nothing is misconfigured. The missing entry is the Claude Enterprise parent organization, which handles identity for all linked organizations and runs no workloads of its own. It never appears in Claude Console. For full Compliance API access, the primary owner or an organization owner creates a Compliance Access Key in claude.ai instead.